**I'm stubbing out the user events for the Zoom Video SDK on Windows from memory. I recall the name-change and manager-change callbacks getting only the user object, with no helper. Right?**

That's right. On `IZoomVideoSDKDelegate`, the SDK's callback interface, `onUserManagerChanged` and `onUserNameChanged` receive only an `IZoomVideoSDKUser*`. The other three user callbacks take an `IZoomVideoSDKUserHelper*` first. `onUserJoin` and `onUserLeave` follow it with a list of users, while `onUserHostChanged` follows it with a single user. These are the declarations in the Windows API reference of the partner-built Zoom plugin in Anthropic's knowledge-work-plugins repository:

```cpp
virtual void onUserJoin(IZoomVideoSDKUserHelper* pUserHelper,
                       IVideoSDKVector<IZoomVideoSDKUser*>* userList) = 0;
virtual void onUserLeave(IZoomVideoSDKUserHelper* pUserHelper,
                        IVideoSDKVector<IZoomVideoSDKUser*>* userList) = 0;
virtual void onUserHostChanged(IZoomVideoSDKUserHelper* pUserHelper,
                              IZoomVideoSDKUser* pUser) = 0;
virtual void onUserManagerChanged(IZoomVideoSDKUser* pUser) = 0;
virtual void onUserNameChanged(IZoomVideoSDKUser* pUser) = 0;
```